A sales manager has tried several calming apps and deleted each one, because their reminders arrive at fixed hours while her tense moments come in the middle of client calls. Kostiantyn Vlasenko had the same complaint, and it led him to build Respiro, an iOS stress management app.

Vlasenko, a project manager at Mythical Games in Kyiv, found that breathing techniques and mindfulness kept his stress under control, but no tool kicked in during actual stress. In Anthropic's May 1, 2026 profile he explained: "The existing apps could notify me to do some deep breathing at 10:00 PM or whatever. But they didn't understand that I'm stressed right now." The idea crystallized while he was on vacation in the mountains of western Ukraine: detect stress signals from personal devices in real time, then offer a guided breathing exercise.